**Q: I'm new to this. I've opened Claude Code in plan mode, but I don't know what to hand it or what to ask for. Is "make a plan" enough?**

Be more specific than that. Claude Academy's AI-native SDLC playbook says to give Claude both `intent.md` and `spec.md`, the documents that describe the intended change, and to request an implementation plan that names three things: the files that change, the order of the work, and the tests that prove it. A request could read:

```
Here are intent.md and spec.md. Write an implementation plan that names
the files that change, the order of the work, and the tests that prove it.
```

Plan mode lets Claude read the codebase while it drafts, and it cannot edit files until you accept the plan.